**An Opus model that can pick up Fable 5.2 reasoning**

If a conversation started on Claude Fable 5.2 or Claude Mythos 5.2 and you want an Opus model to continue with the earlier thinking blocks, choose Claude Opus 5.6. Claude Opus 5.5 answers without that reasoning. So do Claude Sonnet 5.6, Sonnet 5.5, and Haiku 5.5, and even Claude Fable 5.1 and Mythos 5.1. Switching between Fable 5.2 and Mythos 5.2 keeps it. Preserved thinking is the feature that sets these pairings.